**Q: What can I actually do with federation issuers through the Claude platform's beta organization API?**

The Claude platform's beta organization API offers five operations for federation issuers: Create Federation Issuer, List Federation Issuers, Get Federation Issuer, Update Federation Issuer and Archive Federation Issuer. Each one sits under the path `/v1/organizations/federation_issuers`.

Create and List use that base path directly. Get and Update append the issuer's identifier, `{federation_issuer_id}`, and Archive appends the identifier followed by `/archive`. All five operations require an OAuth access token with the `org:admin` scope, and none of them accepts an Admin API key.